**Q: I've been telling our team that scheduled tasks in Claude Desktop on 3P never retry a 429. Is that still accurate?**

Only for versions before 20.24353.0. In Claude Desktop on third-party (3P) 20.24353.0 or later, a scheduled run that gets a 429 response is retried up to three times. The exception is an error that names a cause that lasts longer, such as a spend limit or a daily quota, which isn't retried. Earlier versions don't retry a 429 response at all.

Overload has its own handling. In version 20.10192.0 or later, while the task's model is overloaded, the run first tries other models on your deployment's model list.